A comic-book publisher's build job calls Claude through `ant`, Anthropic's CLI, to proofread lettering scripts. The developer has just moved the job to AWS billing, and his only test is that the commands finish without an error.

That test proves too little. `ant` has no client to construct; it sends commands to Claude Platform on AWS, the Anthropic-operated service on AWS infrastructure, when both `AWS_REGION` and `ANTHROPIC_AWS_WORKSPACE_ID` are set. A missing workspace ID doesn't make `ant` throw, so a forgotten variable can go unnoticed. The check is `ant auth status`:

```bash
export AWS_REGION="..."
export ANTHROPIC_AWS_WORKSPACE_ID="..."
ant auth status
```

Running it in the build job's own environment confirms the setup there. One command is excluded from this routing: `ant beta:worker` does not go to Claude Platform on AWS just because the two variables are set.